**Q: I'm new to administering Claude Desktop, and ours runs on a third-party cloud. I'd like to try tagging Cowork projects so we can sort usage. I assume the first step is asking users to make up their own tags inside their projects?**

No, the first step is yours as the admin. You define the tags with the `usageTags` key in your Claude Desktop configuration. These are Cowork usage tags, labels such as client by which an admin can break down usage. What your users do is fill in those tags on their Cowork projects. Anthropic announced the feature on December 8, 2026 as a beta for organizations running Claude Desktop on a third-party cloud.